`budget_tokens` sets a manual thinking budget on the Claude API, and Claude Fable 5.2, Opus 5.5 and Fable 5.1 don't accept it: a request that includes one returns an error. The same three models also return an error when a request sets thinking to `disabled`. Thinking, the reasoning Claude does before responding, is always on for them at every effort level, on the API as well as in the app. Use adaptive thinking and set the effort level instead.